**Can a later turn switch the structured output format?**

No. On a Claude API message thread (beta) driven by the SDK helper, the format for structured output is settled when the helper is created and stays for the turns that follow. A Ruby app that classifies support tickets, for example, names its model class up front by passing `output_config: {format: MyModel}` to `thread(...)`, then takes the result from `reply.parsed_output`. The equivalent app in Python or TypeScript also declares the format at creation and gets its parsed result by calling `thread.parse(...)`.